A sheet-music marketplace has uploaded thousands of scores for Claude to describe. Its seller dashboard shows details for only the dozen files in one listing, yet the backend pulls the whole file list and filters it in memory.

The Files API on the Claude API can narrow the list itself. As of August 19, 2026, listing files through `/v1/files` accepted an `ids[]` filter, so the backend can ask for just the file IDs attached to the listing. For jobs that do need everything, such as a full inventory, the same operation used `page` and `next_page` pagination to move through the results.

Both features belonged to the current response format, which applied to requests sent without the `files-api-2025-04-14` beta header. If the backend still sends that header, its `/v1/files` requests keep working but return the previous format, so the header has to be removed first.